**Q: Our agent pilot went well. Am I right that the next step is hooking it into more data and bringing business people onto the team, not just hiring more engineers?**

Yes, that matches Phase 2, "expand strategically," in Anthropic's financial services guide to building autonomous AI agents. The guide recommends connecting agents to more systems and names market data feeds, CRM systems and risk databases, saying that each integration multiplies the agent's value. On staffing, it advises building an AI team that combines technologists with business experts. Its stated reason is that the best agents come from teams that deeply understand both domains, the technical one and the business one.